An on-call alert for a Python sports-statistics pipeline sometimes reads "job None failed". The engineer assumes the ID was lost and searches for a job that never existed.

In Claude Managed Agents (beta), `workflow_run.error` covers two cases for agents with dynamic workflows turned on: an error of a workflow run, or a start that the server refused. It includes `error` and `workflow_run_id`. When no run was created, the ID is `null`, which appears as `None` in Python, `nil` in Ruby, `Optional.empty()` in Java and `""` in Go. The alert should check for `None` and report that no run was created.

Order matters for deduplication as well. A run that ends in error gets `workflow_run.error`, with the same error, before its `workflow_run.status_ended`. A pipeline that pages on both events would page twice for one failure.